**Manual mode: typed and pasted links**

Manual mode, in a Cowork task on your computer, lets Claude fetch links that you type or paste without asking you first. A link counts if it is in the message box when you send your message, and the limit is 100 links in each message. This applies to the latest version of Claude Desktop; earlier versions and cloud tasks can differ. It doesn't apply where an organization deploys Claude Desktop with its own model provider.